**Q: I assumed that once we tag our projects, all Claude usage rolls up to them, including Slack and our Bedrock setup. Right?**

That assumption is wrong for both. Project tags, the Claude Enterprise feature for tracking spend by your own cost codes, don't apply to:

- Claude Code on the web, except in projects on the new version of projects (beta)
- Claude for Office
- Claude in Chrome
- Claude Design
- Claude in Slack and Microsoft Teams
- Claude Meetings
- Artifacts
- Voice mode
- The Claude API or the Claude Console

They also don't apply to Claude Code used through Amazon Bedrock, Google Cloud Vertex AI, a gateway, or an API key.